SSE `ping` keepalives are the only events a client sees while the advisor model is working on a streamed request that uses the Claude API's beta advisor tool. The executor model's stream is paused during that time because the advisor sub-inference does not stream. Pings are the standard keepalive events and are emitted roughly every 30 seconds. A short advisor call might complete before any is sent, so the absence of a ping during a brief pause is also normal.